**Developer role versus admin role for tunnels**

The developer role gives read-only access to MCP tunnels (research preview on Claude Platform) in the Claude Console. Someone with that role can open the **MCP tunnels** page and look at tunnel details, and can change none of it. Write actions belong to the admin role in your organization. Those actions are creating tunnels, archiving tunnels, rotating the tunnel token, and managing certificates.